Aisha wants her Agent SDK application to call the Claude API without holding the API key. She already has a small proxy listening on port 8080 that can add the key, and she needs the model calls to pass through it in readable form.

The environment variable `ANTHROPIC_BASE_URL` is the simple way to do this:

```bash
export ANTHROPIC_BASE_URL="http://localhost:8080"
```

Claude Code and the Agent SDK then send sampling requests, the calls to the model, to her proxy instead of directly to the Claude API. The proxy receives plaintext HTTP requests, can inspect and modify them, including injecting credentials, and forwards them to the real API.

The limit is scope. This variable applies only to sampling API requests, so other traffic needs a different route, such as the system-wide `HTTP_PROXY` and `HTTPS_PROXY` variables.